**If I connect GitHub at claude.ai/code for work, my personal GitHub account stays invisible to my company, doesn't it?**

Don't count on that. When you connect GitHub in the browser for Claude Code cloud sessions, Claude can also link GitHub accounts that you own to your Claude organization. This applies to accounts that have the Claude GitHub App installed. On Team and Enterprise plans, the Owners of your Claude organization are able to see the linked accounts, and that includes your personal GitHub account. So if you own a personal account with the Claude GitHub App installed, expect that it can be linked and shown to Owners after you connect in the browser.